**Two image answers and one text answer**

When Claude needs to see the state of a desktop, your application replies either with a picture or with text. The whole display comes back as an image for a `screenshot` call, whose input is empty. A single rectangle comes back as an image for a `zoom` call, which gives the top-left and bottom-right corners:

```json
{ "region": [100, 200, 400, 350] }
```

The pointer's location comes back as short text, for example `X=512, Y=384`, for a `cursor_position` call, also with empty input. All three belong to the Claude API computer use toolset, `computer_toolset_20260801`.